**Can Claude recategorize my Copilot Money transactions or adjust a budget for me? I assumed that was the point of connecting it.**

No. The Copilot Money connector for Claude is currently read-only. It can view your Copilot Money data, but it cannot change transactions, categories, or budgets. You can ask Claude how a budget is going or how much went to a category, and it can answer from your data, but moving a transaction to another category or editing a budget is outside what the connector can do. Copilot Money uses the word "currently" for this limit, so it describes the connector as it stands on its marketplace listing.